**Setting reference: `connection_token_workspace_id`**

`connection_token_workspace_id` identifies an OAuth app's default workspace in Linked billing, a beta feature of Claude Platform. The Claude Console shows it under the label **Default workspace for platform auth mode OAuth tokens**. Its value is one workspace of your own organization, and every request made with a customer's own access token runs there. All new apps must have it set, including apps that will never send a request with a customer's token.